**Whose limit is `enforced_spend_limit_reached`?**

Yours. The Claude API's 429 `enforced_spend_limit_reached` means that your organization has reached the monthly spend cap of its usage tier. In linked billing (a Claude Platform beta), the cap that a customer sets for your app plays no part, so the customer has no way to clear it. Either request a higher monthly spend cap or wait for the next month to begin in UTC. Retrying won't succeed, even if you switch the request to one that you pay for.